**How do pinches work on the Vision Pro simulator in Claude Code Desktop when all I have is a mouse?**

*First visionOS project here. How do I tap, pinch, and zoom?*

In the iOS Simulator pane (public beta, macOS), mouse actions on the Apple Vision Pro simulator's screen stand in for gestures. A click taps, clicking and holding performs a pinch and hold, and dragging performs a pinch and drag. Typing enters text. The **Home** button under the screen opens Home View. For a two-handed zoom, ask Claude to zoom. Testing a visionOS app this way requires Claude Desktop v18.35363.0 or later and the visionOS simulator runtime.